**Q: If I ask the Common Room plugin for companies I've never spoken to, I assume it should look at net-new records instead of my existing accounts. True?**

True, as the likely choice. The Common Room plugin's Prospector usage guide maps requests for new companies to `ProspectorCompany`, the object type for net-new companies drawn from Common Room's external data graph. It gives two example requests: "Find fintech companies in London I haven't talked to" and "Find new companies matching our ICP". Both ask for companies that are new to the user, so the guide points them to `ProspectorCompany` and away from `Organization`, the type for accounts already in Common Room.